**Q: Should my system prompt just tell Claude to call every lookup tool each time, to be thorough?**

That isn't the only option. The system prompt in the Claude Cookbook's Cost Optimization example, a claims agent on the Claude API, splits lookups into mandatory and conditional ones. Four are required on every claim: the claim record, the policy, the policyholder's claim history and the fraud score. The estimate, photos and additional documents are to be pulled only when they affect the outcome. The wording is:

```text
Standard investigation on every claim: retrieve the claim record, the policy,
the policyholder's claim history, and the SIU fraud-indicator score before
deciding; pull the estimate, photos, or additional documents only when the
decision turns on them.
```

SIU is the fictional insurer's fraud unit. To adapt the pattern, name the lookups your task always needs, then state the condition for the rest.